Customers of a car dealership group began receiving service reminders in an unfinished draft format on a Tuesday afternoon. The backend developer had deployed nothing. A colleague in the same workspace had uploaded an experimental revision of the reminder instructions, assuming it would sit unused until release.

The instructions are an Agent Skill, a `SKILL.md` file with bundled resources, attached to the dealership's Claude API requests. Those requests left out the Skill's `version`. With `version` omitted, a request uses the latest version, so a new upload by anyone in the workspace immediately changes what production agents run.

The remedy is to pin: set `version` to a specific, known-good version for each Skill in production requests. Colleagues can then keep uploading revisions without affecting live traffic, and the developer moves the pin only after the full evaluation suite has run on the new version.